The Claude Opus 4.7 tokenizer, which determines how many tokens a piece of text counts as, was adopted by Claude Fable 5 and Claude Mythos 5 when they launched on June 9, 2026. Under it, a given text came to roughly 30% more tokens than on models released before Claude Opus 4.7. That figure was approximate, since content and workload shape decided the exact increase. Real prompts could be measured by calling the token counting API with this setting:

```
model: "claude-fable-5"
```